**`skipWebFetchPreflight` and `CLAUDE_CODE_DISABLE_NONESSENTIAL_TRAFFIC` on developer machines**

`skipWebFetchPreflight: true` and `CLAUDE_CODE_DISABLE_NONESSENTIAL_TRAFFIC=1` are the two settings that stop remaining traffic from developers' Claude Code CLIs to Anthropic in a Claude apps gateway deployment. Unless both are set, the CLIs on client machines still send WebFetch hostname checks and version checks to Anthropic. Requests for plugin marketplaces are a separate matter and have their own off switches.